# How the Anthropic Python SDK reached Messages, Vertex and Bedrock

In about six weeks, from mid-December 2023 to the end of January 2024, the Anthropic Python SDK (anthropic-sdk-python) gained the Messages endpoint and support for two cloud platforms.

The Messages endpoint arrived first. Version 0.8.0, released on 2023-12-19, added it together with streaming helpers, so both date from the same release. Messages was not reported as generally available until version 0.16.0 on 2024-02-13.

The first release of 2024 was a smaller change to the response types. Version 0.9.0 (2024-01-08) gave nullable response properties, meaning fields of a response object that are allowed to be null, a default value of `None`.

Google Vertex support came in version 0.11.0 on 2024-01-23. The note that the Vertex API was no longer in private beta appeared later, in version 0.21.0 (2024-03-19).

Amazon Bedrock followed eight days after Vertex. Version 0.14.0, dated 2024-01-31, included the Bedrock SDK in the Python package. The Messages API for Bedrock was a separate addition, made in version 0.18.0 on 2024-03-04.

The order is useful when reading an old project. A codebase pinned to 0.10.0 has the Messages endpoint, its streaming helpers and the `None` defaults, but predates both cloud integrations. One pinned to 0.11.0, 0.12.0 or 0.13.0 has Vertex support without the included Bedrock SDK. Version 0.14.0 was the first release to follow all four of these additions.